**How many delivery attempts should I expect from Anthropic per Inference hooks request?**

Two at most, and usually one. Anthropic makes a single retry, 100ms later, and only if the attempt to connect to your AI security server failed. After your server has responded, whatever the status or body, that exchange is never sent again.

The second attempt is not a new delivery. It carries the original `webhook-id` header and the original signature, which lets you use `webhook-id` as an idempotency key. It also spends what remains of the first attempt's timeout budget and doesn't start a new one. Inference hooks are available only to Claude Enterprise organizations.